**No workaround through the Compliance API**

A developer who hopes to fetch an attestation's comment through the Compliance API, or to find it in the report downloaded from claude.ai's Security posture page, will not succeed if the page hides that comment. All three routes, the page included, are closed to every member of the organization. This applies to a comment hidden because of data-handling settings under which the organization cannot save comments.